Priya is running a long test suite and wants to glance at its output while she chats with Claude. At full size the terminal takes too much room, and closing it hides the results.

The Code tab of Claude Desktop lets her shrink the pane and keep it visible. She clicks **Minimize** in the pane's header. The button is offered for the Terminal, the Browser, the iOS Simulator, and a side chat, which is a question asked with the session's context without derailing it. To restore the full pane, she clicks **Expand** in the minimized pane's header. The close button beside **Expand** closes the pane instead.

**Minimize** requires Claude Desktop v4.0.0 or later, and v5.11492.0 or later with a third-party provider. In a cloud session, the Browser pane has no such button.